**Code review: treating a missing 400 as permission**

*Context.* The organization has HIPAA readiness enabled on the Claude API. A pull request adds the web fetch tool to a Messages API call path that already carries protected health information (PHI). The author's comment reads: "We catch the HIPAA error below. Web fetch is rated Yes for zero data retention (ZDR), so anything that gets through is fine."

```json
{
  "type": "error",
  "error": {
    "type": "invalid_request_error",
    "message": "The requested features are not available for HIPAA-configured organizations: code_execution."
  }
}
```

*Review: changes requested.*

1. The comment cites the wrong column. Web fetch is "Yes" for ZDR and "No" for HIPAA, and the HIPAA Implementation Guide marks it as not covered. A ZDR arrangement wouldn't block it either. Take it off this path.
2. With HIPAA readiness on, PHI stays out of every feature rated "No" for HIPAA. That rule holds when the API returns a `400` and holds equally when it doesn't.
3. Keep the handler, since the message names the refused features and tells us what to remove before a retry. It can't serve as a gate. Unless a feature's Details entry says otherwise, the API can't be relied on to block a "No" feature under HIPAA readiness, Legacy ZDR or Enterprise Frontier Safeguards ZDR (in beta). Under the two ZDR arrangements, whatever such a feature handles follows that feature's own retention policy.
4. A successful response says nothing about our Business Associate Agreement (BAA), because ZDR eligibility and BAA coverage are separate questions. For each feature on this path, check the guide at trust.anthropic.com/resources as well as the eligibility tables before PHI goes through it.